For the second time today, Claude Code has edited files in the `generated/` folder of Samir's infrastructure repository. He has started typing "don't touch that folder" at the end of every prompt, and he would like to make the rule stick without ending his session.

Claude getting something wrong twice is the signal that a rule is missing from `CLAUDE.md`, the markdown file Claude reads automatically at the start of every session in that directory. Claude Code offers two ways to add a rule mid-session. Samir can open `/memory` and edit the file directly, or he can ask Claude to "remember" the rule, and Claude appends it to the right `CLAUDE.md` for him:

```text
Remember this rule: do not edit generated/.
```

One line addressing the mistake is enough.